To know when a Claude Tag Slack channel should be read again, watch for a later timestamp on Claude Tag's record of it. A newer time is not proof of a changed setting: every setting change advances it, but a change to something that appears in no response can do so too. A Bundle being attached or detached does not advance it on its own. The Anthropic Terraform provider exposes this time as the read-only `updated_at` of `anthropic_beta_claude_tag_slack_channel`.